While planning an add-on for Claude Code, a game studio's tools engineer named Kenji gets stuck on a design question: who decides when each piece gets used? Some pieces should be in the hands of the person at the keyboard, some should be up to the host application, and some Claude should reach for by its own choice.

The Model Context Protocol (MCP), which connects Claude Code to external services through MCP servers, assigns control by component:

- Prompts (templates) are user-controlled.
- Resources (access to data) are application-controlled.
- Tools (actions) are model-controlled.

Kenji can sort his list accordingly. A bug report template that his teammates invoke belongs in a Prompt. Data whose use the application governs belongs in a Resource. An action that the model should decide to take, such as converting a file, belongs in a Tool.